**Q: In the claude-api skill's full eval report, I clicked my second variant in the Summary table and a panel slid open with nothing in it. Is that normal?**

It isn't. That panel is the diff drawer, which opens when you click a non-baseline row in the Summary table of the full viewer built by `build-report.mjs`. For each such variant it should show two things: a diff and a rationale for the change.

An empty drawer means that the variant's `change.md` / `change.patch` files are missing. Supply them for that variant and rebuild the report. When your report has more than one variant, click every non-baseline row before handing `report.html` over, since each one should have its own diff and rationale.